**On the Anthropic-run Google Cloud option, where do the model name and the API version go in a raw HTTP request?**

Put them exactly where the Claude API expects them. Claude Models on Google Cloud (Anthropic managed) exposes Claude API endpoints, which follow the pattern `/v1/{endpoint}`, and its request format is the same as the Claude API's. The `model` field belongs in the request body, and the version travels in the `anthropic-version` header. Watch the spelling: the header name has a hyphen. The underscore form, `anthropic_version`, is a request body field that belongs to the other offering, Claude Models on Google Cloud (Google managed), which also takes the model in the URL.